`/law-student:customize` is the command for the `customize` skill of the law-student plugin, which Anthropic publishes in its claude-for-legal GitHub repository. The skill gives a law student a guided way to change one thing in their study profile, such as a class or a learning preference. Using it avoids both repeating the full cold-start interview (the plugin's first-run setup) and editing YAML by hand. An optional argument is described by this hint:

```
argument-hint: "[section name, or describe what you want to change]"
```